Before recommending a search toolkit to her marketing team, Shu Fen Yang wants to know exactly which areas it covers and whether colleagues must remember to switch each one on.

The SearchFit SEO plugin for Claude Code includes 11 skills, and they are auto-activating: the relevant skill starts by itself when a request calls for it. The skills are:

1. SEO audit
2. Technical SEO
3. On-page optimization
4. Broken link detection
5. Internal linking
6. Schema markup
7. Content strategy
8. Content briefs
9. Keyword clustering
10. AI visibility tracking
11. Content translation

Shu Fen can check this list against her team's work, from writing briefs to translating pages, and tell colleagues that SearchFit SEO activates the matching skill automatically.